Step by step, a museum's exhibit-booking agent gets more expensive than the curator's developer predicted. He multiplied the fixed setup cost by the number of requests and ignored everything the agent looks at while navigating the ticketing site and the desktop calendar.

With Claude's computer use and browser use tools, the toolset definition overhead (about 4,500 input tokens for `computer_toolset_20260801` and about 6,600 for `browser_toolset_20260801`, with default members) is only the starting point. Screenshots and zoom images returned in tool results are billed as image input on top of it.

Non-image results count too. For computer use, tool execution results returned to Claude consume tokens. For browser use, so do text results such as accessibility trees, page text, and console or network entries. His forecast needs separate lines for images and for these results.